**Q: My spreadsheet gives one projected cost per Claude model tier, and the top tier's number is over the line. Isn't that enough to rule it out?**

A single point estimate cannot establish that a tier is too expensive. In measured Claude cost searches, projections have missed in both directions: about 2× optimistic and 2.8× pessimistic. An estimate over the line can therefore belong to a tier whose real cost is under it.

Put the error band around your number. The line to test is whether the tier's low-effort configuration could cost less than the next tier down at medium effort. Exclusion requires that no projection inside the band gets under that line, and also that no evidence suggests the tier saves enough tokens per task on your kind of workload to close the gap.